**Design note: project layout for offering EFS on Google Cloud**

**Context.** We serve Claude models on Google Cloud (Google managed) to our own end customers and plan to offer them Enterprise Frontier Safeguards (EFS), a beta feature that stores retained prompts and responses in our Cloud Storage bucket.

**A new project for EFS calls.** EFS requires a project reserved for end customers with EFS, with no production traffic, where the person doing setup is Owner. Reusing our live project is ruled out, as its requests can be refused during setup. Had the project been shared with another of our Anthropic organizations, we would have needed to consult the account team first.

**A second project for storage.** Buckets and the encryption key are allowed in either the calling project or another one. We chose a separate one, so both projects must be linked. In the Verification Portal (portal.anthropic.com), the path is **Linked accounts**, **Link account**, **Google Cloud**, project ID, the gcloud commands the portal provides, **I've granted access**, **Customer use**, **Verify**.

**Which organization.** Ours exists on the Claude Console as a company and did not come through Google Cloud Marketplace, as required. An Organization Admin does the work and double-checks the signed-in organization, because we cannot undo a link ourselves.

**Customer separation.** Customers share the calling project. Each has an individual user profile in our Anthropic organization, and our service includes its ID on every request for that customer, so one customer's issue can be isolated from the rest.

**Approval request.** The account team gets our organization name, our decision on using our own encryption key, and the calling project's number, from `gcloud projects describe PROJECT_ID --format='value(projectNumber)'`. We accept the EFS terms for customer use on request.